When a database query fails, a bakery chain's ordering assistant sends back an empty list, so Claude's script concludes that there is no flour on order. The developer chose that workaround because he didn't know how to report a failure to running code.

With programmatic tool calling on the Claude API, code in a code execution container (tool version `code_execution_20260120` or later) waits for his application's answer. A failure goes back the same way as a success: an ordinary `tool_result` block whose `content` is the error text.

```json
{
  "type": "tool_result",
  "tool_use_id": "toolu_abc123",
  "content": "Error: Query timeout - table lock exceeded 30 seconds"
}
```

Claude's code receives this error and can handle it appropriately. The block belongs in a `user` message that contains only `tool_result` blocks, so any explanation of the failure must go inside `content` and not in a separate text block.